For each tool call that needs approval, the reference custom tool loop (TypeScript, Claude Managed Agents beta) treats the first processed `user.tool_confirmation` event as the decision. The event may come from this process, from an earlier run of it or from a different client. If it is an allow, an approval prompt that is still open ends. Because the sender isn't considered, a script holding an API key, a Claude API access token or a self-hosted worker's cloud credentials could approve its own call, so keep those credentials away from scripts.